**Q: When Claude Code hands work off to a helper agent, can I see what it was asked to do before it starts?**

Those helpers are subagents, and Claude Code spawns them with the `Agent` tool. A `PreToolUse` hook matched on `Agent` runs before the call and receives four string fields in `tool_input`. `prompt` holds the task for the agent to perform, and `description` is a short description of that task. `subagent_type` names the type of specialized agent to use. `model` is an optional model alias that overrides the default, so it won't appear on every call.

```json
{
  "prompt": "Find all API endpoints",
  "description": "Find API endpoints",
  "subagent_type": "Explore",
  "model": "sonnet"
}
```